Migma, the email marketing plugin for Claude, reports on results after a send. Users can ask for delivery, opens, clicks and bounces. Claude then turns the strongest signals into the brief for the next email. Migma's listing on the Claude marketplace says that every campaign teaches the user something and that the next one starts smarter.